**Q: I've wired up chat widgets before. The Install Messenger skill in the Intercom plugin for Claude Code only produces a frontend snippet, and the server side is left to me, correct?**

That is mistaken, because the skill covers both sides. According to the Intercom plugin's listing in the Claude marketplace, Install Messenger generates backend code as well as frontend code, and the listing describes that code as production-ready. The purpose of the generated code is to add the Intercom chat widget, known as the Intercom Messenger, to your app. The listing also states that the integration comes with secure JWT-based identity verification. Both "production-ready" and "secure" are the listing's own descriptions of what the skill produces.